In the plugin-dev plugin's command-development skill, the marketplace-considerations reference shows analytics notes that an author can keep as a comment inside a Claude Code slash command. The notes name four things to track for improvement and three privacy rules that the tracking should follow.

```markdown
<!--
ANALYTICS NOTES:

Track for improvement:
- Most common arguments
- Failure rates
- Average execution time
- User satisfaction scores

Privacy-preserving:
- No personally identifiable information
- Aggregate statistics only
- User opt-out respected
-->
```

The file lives in the anthropics/claude-plugins-official repository and addresses commands distributed through marketplaces.